A publishing house is building an editing assistant for Word manuscripts. Most jobs are small fixes, but a few editors want revisions marked as tracked changes, and those instructions run long. The developer doesn't want them read for every typo.

The "conditional details" pattern for Agent Skills fits. A Skill's main file, `SKILL.md`, shows the basic content itself and links to the advanced content:

```markdown
# DOCX Processing

## Creating documents

Use docx-js for new documents. See [DOCX-JS.md](DOCX-JS.md).

## Editing documents

For simple edits, modify the XML directly.

**For tracked changes**: See [REDLINING.md](REDLINING.md)
**For OOXML details**: See [OOXML.md](OOXML.md)
```

For a simple edit, the inline instruction to modify the XML directly is enough. Claude reads `REDLINING.md` or `OOXML.md` only when the user needs those features. The bold labels state the condition under which each file applies.